Spacefast is a plugin listed in the Claude marketplace under the tagline "Build and share your AI work". According to its listing, the plugin turns an idea into something that can be shared with other people. The listing names four kinds of result: a website, a dashboard, a report or a small web tool.